**We rank tickets P1 through P4. I believe Anthropic's Customer Support plugin uses the same four-level scale. Can you confirm?**

Yes. The plugin's `ticket-triage` skill includes a P1-P4 priority framework. In the README's illustrative triage example, a blank dashboard for an Enterprise customer is rated "P2 — High (core feature broken, enterprise customer)".

Priority is one of four things the skill covers. The others are a category taxonomy for classifying issues, routing rules for deciding where a ticket goes, and duplicate detection. The `ticket-triage` skill is one of five skills in the plugin, which Anthropic publishes in its knowledge-work-plugins repository.